**Why Claude Code skipped a slow mod hook**

When Claude Code skips a mod's event handler, one cause is that the handler's own work ran too long for a single event. Versions before v2.1.339 allow 10 seconds, and v2.1.339 raised that to 40 seconds. Waiting on `next` or on mods API methods such as `$.fs.write` leaves this clock untouched, but a pause through `$.clock.sleep` uses it up. The tightest form of this per-hook execution limit applies to `prompt.edit` hooks, which must finish their own work in 50 milliseconds.